The flat-score path is a safeguard in the lead-triage skill of Anthropic's small-business plugin. After scoring, Claude is told to check whether the scores actually separated. If the highest and lowest composite scores differ by less than 10 points, the CRM has no signal to rank on. Claude is then not to present the order as a ranking, but to say plainly that the signals are empty and order the leads by CRM facts instead. The skill gives its reason: "A false ranking sends the owner to call the wrong person."